PKCE, short for Proof Key for Code Exchange and pronounced "pixy", is a security extension to OAuth 2.0. It exists for public clients, meaning apps that cannot securely store a client secret. The partner-built Zoom plugin in Anthropic's GitHub repository anthropics/knowledge-work-plugins covers it in a concept guide inside its OAuth skill, at `skills/oauth/concepts/pkce.md`. That plugin is a Claude plugin for planning, building and debugging Zoom integrations.